**Asking Claude about a document with one retrieved chunk**

Suppose a user asks how many bugs engineers fixed this year, and a vector database search has returned the software engineering chunk of a company document. The developer can hand both to Claude in this form:

```
Answer the user's question about the financial document.

<user_question>
How many bugs did engineers fix this year?
</user_question>

<report>
## Section 2: Software Engineering
This division dedicated significant effort to studying various infection vectors in our distributed systems
</report>
```

The chunk's heading travels with its text between the `<report>` tags. This instruction, question and report layout is the retrieval-augmented generation (RAG) prompt pattern from the Claude Academy course on Claude with Google Cloud's Vertex AI.